Turning on risk detection for your agents comes last. In self-hosted Claude Managed Agents (ask your Anthropic account team for access), that feature sends its alerts by email, so the server must be prepared once beforehand. You describe the SMTP server in the settings file, supply its password through the environment variable `CMA_MAIL__PASSWORD`, and restart, which fails any check that is running at that moment. How do you know the configuration took hold? Search the startup log for this line:

```text
risk detection digest email: on
```